**Every API I've used says 401 when I forget credentials. Same for the Compliance API?**

Mostly not. A request with no API key, or with a key type that the Compliance API doesn't accept, such as a Developer API key (`sk-ant-api03-...`), usually gets 404 `not_found_error` with the message `Not found`. That response is identical to the one for a path that doesn't exist, and list calls such as `GET /v1/compliance/activities` return it too.

Two endpoints answer these requests with 401 `authentication_error`: `GET /v1/compliance/organizations/{organization_id}/settings` and the Security posture endpoint, `GET /v1/compliance/organizations/{organization_id}/security_posture`. The accepted key types are the Compliance Access Key (`sk-ant-api01-...`) and the Console Admin API key (`sk-ant-admin01-...`). One of those that fails to authenticate gets 401 on every endpoint.